Choosing between the two "system" documents for Claude Fable 5.1 depends on the question being asked. If the question concerns safety evaluations, deployment decisions, or how either applies to Claude Mythos 5.1, the answer is on www.anthropic.com, in the system card (`/claude-fable-5-1-mythos-5-1-system-card`). If the question concerns the prompt that the model runs with on claude.ai and in the Claude apps, the answer is on platform.claude.com, on the system prompt page (`/docs/en/release-notes/system-prompts/claude-fable-5-1`).